**`content_block_start` and how blocks stream, per the Ruby SDK's CLAUDE.md**

`content_block_start` is the point at which some content blocks arrive already complete, according to CLAUDE.md in anthropics/anthropic-sdk-ruby. Other blocks, compaction being the example given, arrive as a placeholder followed by one delta. The file lists the belief that every block streams as text-style appends among the streaming assumptions that don't hold, each of which has bitten the SDK's stream accumulator at least once.